**Q: I write React daily. For interactive charts in the claude-tag-data-viz graphing skill, I take it Claude writes JSX and runs a build?**

No JSX and no build step are involved. The graphing skill in Anthropic's claude-tag-data-viz plugin has the Recharts component written in plain `React.createElement`, using `window.Recharts`, and passed as a string to chartkit's `ck.write_html`:

```python
component = """
(function () {
  var e = React.createElement
  var R = window.Recharts
  var DATA = window.__CHART_DATA__
  function App() {
    return e(R.ResponsiveContainer, { width: "100%", height: 420 },
      e(R.LineChart, { data: DATA },
        e(R.CartesianGrid, { stroke: "GRID", vertical: false }),
        e(R.XAxis, { dataKey: "x" }), e(R.YAxis, null),
        e(R.Tooltip, null),
        e(R.Line, { dataKey: "y", stroke: "ACCENT", strokeWidth: 2.4,
                    dot: false, isAnimationActive: false })))
  }
  ReactDOM.createRoot(document.getElementById("root")).render(e(App))
})()
"""
ck.write_html("out/report.html", data, component, title="What the chart shows")
```

Real theme colors should replace `GRID` and `ACCENT`. The skill says to keep `isAnimationActive: false` so the chart is complete the moment the file opens.